**Q: When would anyone pick Anthropic hosting over Azure hosting for a Claude deployment in Microsoft Foundry? Trying to understand the trade-off.**

The deciding factor is which models and features you need. Hosted on Azure is the recommended option for most workloads, but its lineup is limited to some Opus, Sonnet, and Haiku models. Hosted on Anthropic carries every Claude model available on Microsoft Foundry.

Choose Hosted on Anthropic in two cases: your workload needs a model that is hosted only on Anthropic, or it needs a feature that is available only when hosted on Anthropic. Claude Opus 5.6 is an example of the first case, since on Foundry it is hosted on Anthropic only. If neither case applies, Hosted on Azure is the option to use.